**Q: Charting daily spend per person for Claude Enterprise. Some people have fewer than 14 points over two weeks. Bug?**

There are two ordinary explanations. With `time_bucket_width` set to `1d`, the cost endpoint of the Usage and Cost Analytics API returns one row per member for each day *with usage*, so idle days produce no row. The other possibility is that you stopped paging early: you have to go through every page to collect every member's full series.

This Python SDK query covers two weeks and needs the `read:analytics` scope:

```python
import anthropic

client = anthropic.Anthropic()

cost_rows = client.beta.organization.analytics.cost.list(
    starting_at="2026-06-09T00:00:00Z",
    ending_at="2026-06-23T00:00:00Z",
    time_bucket_width="1d",
    actor_types=["user_actor"],
    group_by=["actor"],
    limit=1000,
)
```